A meeting-notes app has run for months on Claude Opus 5 through the Claude API. The developer points a test workspace at `claude-fable-5-2`, and even a one-line prompt fails with a 400 `invalid_request_error`. Nothing in the request body seems wrong.

The thing to check is the workspace's data retention. Claude Fable 5.2 requires 30-day data retention, and on the Claude API a request from an organization or workspace without it returns exactly this error. Claude Opus 5 is available under a legacy zero data retention (Legacy ZDR) arrangement, so an organization on Legacy ZDR could use that model without trouble. Claude Fable 5.2 isn't available under Legacy ZDR unless Anthropic expressly authorizes it.

An organization in that position has two paths: enable 30-day retention for the workspace, or confirm eligibility with its Anthropic account team. This step belongs ahead of all other migration work.